# What the Scribe 5-Minute Preflight Runbook Is

The partner-built Zoom plugin for Claude, kept in the GitHub repository anthropics/knowledge-work-plugins, includes a `scribe` skill for Zoom Scribe, Zoom's transcription service. That skill contains a checklist called the Scribe 5-Minute Preflight Runbook, which is meant to be used before deep debugging of an integration. It moves through product choice, credentials, mode selection, storage and webhook inputs, the post-processing contract, quick probes and a fast decision tree, and it ends with links to Zoom's documentation.

Product choice comes first. Transcription that works from files or from storage stays on `scribe`. A live meeting media stream, or live transcription without a bot, should use `rtms` instead. When a meeting bot joins and records before anything is transcribed, Meeting SDK Linux is chained first.

Credentials are the second check. The integration needs a Build-platform issuer credential pair, and it generates a JWT (JSON Web Token) using `HS256` with an expiry of one hour or less. The secret stays on the server side. The decision tree at the end of the runbook ties back to this step: a `401` or other authentication failure means the wrong credential pair or an expired JWT.

The third check is the processing mode. Fast mode handles one short file and gives an immediate JSON response. The runbook quotes its current limits from the API spec as a maximum file size of `100 MB` and a maximum duration of `2 hours`. Batch mode is the choice for many files, for long recordings, or for archive-style processing.